**Vague titles and unstable links in cited answers**

A citation labeled "Doc 7" that points to a temporary link tells a reader little. Since Claude's citations carry the source and title the application provided, the fix lies in how the application builds its `search_result` blocks for the Claude API. Replace temporary links with clear, permanent URLs in `source`, and use one source format everywhere instead of varying it by data store. Write a `title` such as "Pricing Plans" that describes the content accurately, and keep the formatting of results consistent.